If no catalog read has returned a fitting category for a miscategorized listing, the move still gets staged for approval in the current turn. The name implied by the request serves as the destination, and the note records it as an assumption; a category returned by a catalog read is used when there is one. Staff see the old and new category in the preview and correct the name there. Anthropic's anthropics/commerce-agents repository lays out this handling for Claude in the merchant agent's catalog-listings skill.